A nonprofit's volunteer designer moved the group's style guide from claude.ai/design to Claude. She wants to look at each section and tweak it, but the page lists only an overview and files. She also hand-built a navigation menu she's fond of.

"Finish setting up" is the option for this. People who can edit a design system moved from standalone Claude Design see it, and choosing it asks Claude to reorganize the files so sections can be previewed and edited.

It carries a risk for her menu. "Finish setting up" can't be undone, and her own navigation or interactive pages may not come back as they were. She should download a copy from the standalone version first, which stays available until December 14, 2026. Claude can already use the moved design system without this step.